**Questions and answers: what happens to the router?**

These answers follow the plan from the 2026-10-08 audit of the support-desk example in anthropics/single-agent-loop-kit.

**Does the router disappear?** It does not. The audit gave it the verdict "main" with high confidence. It sees every request and already writes the final reply, so it becomes the single loop.

**Which parts of the routing machinery are removed?** The plan calls them glue, and they go away as subagents fold into the main agent. The list includes the `delegate` tool and its enum of specialists, the step that writes the final reply from subagent summaries along with its brief/summary hops, and the router's rules about routing order. `run_subagent` and the per-agent loop also go, staying only for diagnostics as a tool.

**What changes in the router prompt?** The rule "MUST NEVER answer yourself" is removed at the first fold. "Think step by step", which also appears in the returns prompt, is described as old-model scaffolding.

**Were the router's rules consistent?** The plan flags three conflicts. One rule puts orders before shipping while another puts shipping first for timing. A returns-first rule fights cross-domain requests. An instruction to be "concise" clashes with a mandatory closing line.

**What did the traces show about orders and shipping?** In the coupling map, orders ran right before shipping in 96 of 96 shipping traces, and shipping needs the tracking id that orders returns. The audit gave the pair a merge verdict with high confidence.

**Is routing accuracy still worth measuring?** `evals/routing_accuracy.jsonl` has 8 inputs and no runner, and it checks only which subagent is picked first. The plan leaves it as is while the router exists but rules it out for comparing designs, since it loses meaning once nothing remains to route to.